A 25 MB Messages request sits well under the first-party Claude API's 128 MB maximum, yet it is too big for one cloud platform: Amazon Bedrock, where the limit is 20 MB. At 31 MB, a request also exceeds the 30 MB allowed by Claude Models on Google Cloud (Google managed). The highest of these cloud ceilings, 32 MB for Messages and Token Counting, belongs to three Anthropic-operated platforms: Microsoft Foundry, Claude Platform on AWS, and Claude Models on Google Cloud (Anthropic managed).